`contact_windsor`, `get_subscription_url`, `get_windsor_login_url` and `get_current_user` are four of the tools shown on the Claude marketplace page for the Windsor.ai plugin, which connects Claude to 350+ data sources. Four more on that page carry "destination" in their names, and they are `create_destination_task`, `get_destination_tasks`, `get_destination_setup_info` and `get_destinations`.